Farid, a network engineer at a regional hospital, likes narrow firewall rules. His habit is to capture traffic and then permit only the URL paths he observed. Now he is preparing the network for Claude Code under the HIPAA configuration, the Claude Enterprise setting for organizations that handle protected health information and have a Business Associate Agreement with Anthropic.

Path-level rules are the wrong approach here. Each required host should be allowed whole, not by individual paths, through both the proxy and the firewall, over HTTPS on port 443. For example, he allows all of `api.anthropic.com` for Claude API requests, and all of `claude.ai`, `claude.com`, and `platform.claude.com` for sign-in and token refresh.

Browser sign-in can need more hosts than Anthropic lists, so completing the list doesn't guarantee that browser sign-in has everything it needs.